**Scrolling one pane while typing in another**

A site reliability engineer splits tmux into two panes, with a shell on the right and Claude Code on the left. While working in the shell she wants to glance back at Claude's earlier output, but she has to switch panes each time before she can scroll.

Claude Code's fullscreen rendering, a research preview with mouse support, works inside tmux. Scrolling it with the mouse wheel while another pane is active needs tmux's own mouse mode. She adds this line to `~/.tmux.conf` and reloads the config:

```bash
set -g mouse on
```

The wheel then scrolls Claude Code while the shell pane is the active one. This advice does not cover iTerm2's `tmux -CC` integration mode, which is incompatible with fullscreen rendering.